`get_normalized_expression` is the method of a trained totalVI model that the scvi-tools skill in Anthropic's Bio-Research plugin (repository anthropics/knowledge-work-plugins) uses on CITE-seq data, which pairs RNA with surface protein measurements. Called with `return_mean=True`, it returns two values in a fixed order: normalized RNA expression first, denoised protein expression second. The skill's totalVI reference stores the RNA as a layer of the AnnData object `adata` and the protein in `obsm`.

```python
rna_norm, protein_denoised = model.get_normalized_expression(return_mean=True)
adata.layers["totalVI_normalized"] = rna_norm
adata.obsm["protein_denoised"] = protein_denoised
```